**Q: I'm doing a security review of the Statement Auditor managed-agent template in anthropics/financial-services. Which component is exposed to the untrusted statements, and what is it permitted to use?**

That component is `statement-reader`. Statement Auditor audits pre-generated LP statements, treats them as untrusted, and divides the work among three isolated tiers. Of the three, `statement-reader` is the only tier that touches untrusted documents.

Its tools are limited to `Read` and `Grep` only, and it has no connectors. It therefore lacks the `Write` and `Edit` tools held by the `flagger` tier, the `Glob` and `Agent` tools held by the `reconciler` / Orchestrator tier, and the read-only `nav` connector that `reconciler` / Orchestrator uses. Neither of those two other tiers touches untrusted documents.